`ANTHROPIC_API_KEY` is the environment variable from which the Anthropic SDK's default client and the CLI read the Admin API key for Rate Limits API calls. With an Admin API key in that variable, the Python SDK client below needs no arguments to call the Rate Limits API, which is part of the Claude Admin API.

```python
client = anthropic.Anthropic()

rate_limits = client.organization.rate_limits.list()
```